# Troubleshooting: Following the Skills Over MCP Working Group's Meetings

The Skills Over MCP Working Group maintains the Model Context Protocol (MCP) Skills extension and meets on Tuesdays in its Working Session. The entries below cover problems with finding the meeting and its records.

**Symptom: You arrived at 9:00 AM Pacific on Tuesday and the session was already under way or over.**
Possible cause: 9:00 AM Pacific is only the default. Now and then a session is scheduled earlier so that it suits non-US time zones better.
Fix: Before each session, check meet.modelcontextprotocol.io, where the group's meetings are published.

**Symptom: You can't tell whether a session is relevant to you.**
Fix: Read the agenda. Agendas are posted ahead of time, in line with MCP meeting policy.

**Symptom: You missed a session and can't find the notes in `modelcontextprotocol/ext-skills`.**
Cause: Notes are published in another repository.
Fix: Open the `modelcontextprotocol/modelcontextprotocol` repository on GitHub, go to Discussions, and select the category named "Meeting Notes — Skills Over MCP WG".

**Symptom: The notes refer to a past decision or design, and you want the background.**
Fix: Switch to `modelcontextprotocol/ext-skills`, which contains the Skills extension specification and the Working Group's documents. These paths are the ones to try:

```
docs/decisions.md         decision log
docs/archive              archived design work
docs/implementations.md   implementations
```